**Q: Do I need to install `esptool` and `pyserial` myself for cwc-makers?**

Neither needs a manual install. The onboarding scripts used by the cwc-makers plugin for Claude Code install `esptool` automatically on their first run. `pyserial` is handled differently: it is vendored in the upstream `moremas/build-with-claude` repository, meaning that a copy ships inside that repository, which `/maker-setup` fetches at the start of onboarding.

The prerequisite you supply for setting up the M5Stack Cardputer-Adv is Python 3.10+ on the host machine. Git is optional, because `/maker-setup` falls back to a curl+tar download when git is missing.